Read-only, triage and send are the three access levels that govern what Claude may do with a mailbox. A level is assigned per account and per shared inbox, so two mailboxes can carry different settings. The place to change them is Spark Desktop > Settings > AI Agents. This permission scheme belongs to the Spark plugin, which links Claude to a user's inbox.